**What does the canvas-design skill say about color, and what overall feeling is the finished piece meant to have?**

On color, Anthropic's canvas-design skill asks Claude for a limited palette that feels intentional and cohesive. The artwork is anchored with a simple phrase, phrases or details placed subtly. For the overall feeling, Claude is told to embrace a paradox: using analytical visual language to express ideas about human experience. The skill wants the result to feel like an artifact that proves "something ephemeral can be studied, mapped, and understood through careful attention."